# Design note: three choices behind the MCP `ttlMs` field

SEP-2549, "TTL for List Results", is a Final Model Context Protocol (MCP) proposal created 2026-04-09. It gives results such as those of `tools/list` and `prompts/list` a time-to-live (TTL) field, `ttlMs`, which says how long a client may consider the response fresh. The proposal records the design as accepted, and later protocol changes appear only in the current specification.

## The TTL travels in the JSON body

HTTP-based transports could in theory carry a `Cache-Control` header, but MCP is transport-agnostic. It also operates over stdio and supports pluggable transports where HTTP headers may not be available. A field in the response body works uniformly on all of them.

## The unit is integer milliseconds

The authors wanted a single unit for all TTLs across MCP, and MCP Tasks has use cases for TTLs shorter than one second. This departs from several familiar systems:

| System | Unit |
| - | - |
| HTTP `Cache-Control: max-age` | Integer seconds |
| DNS TTL | Integer seconds |
| GraphQL `@cacheControl` (`maxAge`) | Integer seconds |
| gRPC `grpc-retry-pushback-ms` | Milliseconds |
| MCP `ttlMs` | Integer milliseconds |

The gRPC value is a server-provided retry hint, so it serves a different use case while following a similar pattern.

## Notifications stay

Server-push `list_changed` notifications, such as `notifications/tools/list_changed`, are not replaced. A notification invalidates a cached result immediately, which is valuable on long-lived connections. The TTL is optimized for stateless transports and for cutting unnecessary polling. Since the mechanisms address different use cases, a server can offer both: it might return `ttlMs: 300000` (five minutes) on its tool list and still send a notification when the tools change sooner.